A developer at a publishing house is building a form that lets managers cap a staff member's Claude usage credit spending. Her test run fails twice: once when she picks "weekly", and once for a contractor who has left the organization.

Both failures follow from the body rules of `POST /v1/organizations/spend_limits` in the Claude Enterprise Admin API (public beta, Enterprise organizations with usage credits enabled, `write:spend_limits` scope). `scope` and `amount` are required, while `period` is optional and defaults to `"monthly"`:

```json
{"scope": {"type": "user", "user_id": "user_01AbCdEfGh"}, "amount": "50000", "period": "monthly"}
```

Any period other than `"monthly"` returns 400 "period: not yet supported", so the weekly option should come off the form. The departed contractor triggers 400 "scope.user_id: not a member of this organization", and a badly formed ID returns 400 "scope.user_id: malformed".